Two things are worth seeing in an environment where the `anthropic` Python SDK 1.x has been installed: that the SDK and its HTTP dependency `httpx2` both import, and which SDK release is present. A single shell line answers both, loading the two packages and then writing out the version number:

```bash
python -c "import anthropic, httpx2; print(anthropic.__version__)"
```